# Questions a Cloud Admin Asks Before Running Anthropic's Link Setup

**A colleague asked me to "link" our AWS account to Anthropic. What does that mean?**
Anthropic has programs that give approved organizations more access to Claude, and the Cyber Verification Program is one of them. When Claude is called from a cloud account, Anthropic can't tell on its own which organization owns that account. A linked cloud account fixes this. It is an AWS account, Google Cloud project, or Azure subscription that your organization has proved it administers, so the organization's approved programs can apply there.

**Why does it have to be me?**
The setup can be run only by someone who administers the account, and that restriction is what makes the link proof of ownership. The work has three parts. Your organization types the account's ID into the Verification Portal, the place where organizations request Anthropic's programs. You, as admin, run a short setup inside your cloud. The portal then checks the result.

**What does Anthropic get to see?**
Granting verification access gives Anthropic read access to your cloud. What that access covers is not the same on every cloud provider.

**Is that access permanent?**
No. You can remove the verification access later.

**Is there a reason to hold off?**
Yes, in three cases. Talk to your Anthropic account team before linking if the account already has zero data retention (ZDR), if it has a data retention exemption, or if your organization offers ZDR to its end customers. The setup itself opens with a step in which you check for reasons to wait, so do not skip past it.